**Q: Baseline test score 72% (interval 66–78), winner 75% (interval 69–81). Can I call this `/claude-api hillclimb` run a win?**

You can't. Those confidence intervals overlap, which puts the delta within noise of zero. For a hill-climb on a Claude app, where you repeatedly change the app and re-score it on a fixed eval, the test-score delta counts as noise in either of two situations: the baseline and winner intervals overlap, or a paired test over the cases isn't significant. Your numbers meet the first condition.

State that plainly in the final report and recommend not merging. Telling the app's owner "this didn't move the needle, here's what I'd try with more budget" serves them better than presenting three points as a real gain.